**Q: I'm building my first MCP server in Python. Do I really have to write out a JSON schema for every tool by hand?**

No. With the official MCP Python SDK, each tool is an ordinary Python function. You put a decorator above it, add type hints to its parameters, and attach a short description to each one. From those pieces the SDK generates the schema that Claude can understand, so you never write the JSON yourself. With version 1 of the SDK, where the server class is `FastMCP`, it looks like this:

```python
from mcp.server.fastmcp import FastMCP
from pydantic import Field

mcp = FastMCP("DocumentMCP", log_level="ERROR")
docs = {"plan.md": "The plan outlines the steps for the project's implementation."}

@mcp.tool(
    name="read_doc_contents",
    description="Read the contents of a document and return it as a string."
)
def read_document(
    doc_id: str = Field(description="Id of the document to read")
):
    if doc_id not in docs:
        raise ValueError(f"Doc with id {doc_id} not found")
    return docs[doc_id]
```

The `FastMCP` import shown here does not work on version 2, which renamed the class to `MCPServer`.